The content capture check for Claude Desktop on third-party (3P) shows whether a device sends what people type and the inputs of Claude's tools to the OpenTelemetry Collector. On the device, open a new task or a new Code session and send this prompt:

```
Run this command: echo laptop1-capture-check
```

Approve the command if Claude asks, then search the stored log files for the prompt's text. For every check, swap `laptop1` in both the prompt and the search for a new name made of letters, digits, and hyphens, so that only that check's lines match.